# Decision Guide: Does the Claude Code Sandbox Policy Apply Here?

An organization's Bash sandboxing policy for Claude Code, delivered as managed settings, has the operating system limit Claude's shell commands. Use these questions to work out whether a given activity is subject to the policy's file, host, and credential limits.

**Is the activity coming from a local MCP server?**
If so, the limits do not cover it. A local Model Context Protocol server runs outside the sandboxing policy, and the way to govern it is managed MCP.

**Where is the session running?**
In an Anthropic-hosted environment, do not assume that the sandbox is active. Claude Code can start there without the sandboxing dependencies, and commands then run unsandboxed. Compare this with a Linux or WSL2 computer under a policy that sets `sandbox.enabled` and `sandbox.failIfUnavailable` to `true`: Claude Code exits at startup when `bubblewrap` or `socat` is missing.

**Who issued the shell command?**
A command that the developer typed after `!` is unsandboxed in most sessions, so treat it as outside the policy.

**Does the command match an exclusion?**
`excludedCommands` is the key that lists commands exempt from sandboxing. A match means that the command can run unsandboxed.

| Activity | Relation to the policy's limits |
| - | - |
| Local MCP server | Outside; control it with managed MCP |
| Command typed after `!` | Unsandboxed in most sessions |
| Command matching `excludedCommands` | Can run unsandboxed |
| Command in an Anthropic-hosted session with missing dependencies | Unsandboxed |

The last three rows are the exceptions among shell commands and sessions. They show that being a shell command is not enough to guarantee sandboxing: typed commands, excluded commands, and Anthropic-hosted sessions can all fall outside the limits that the administrator set.